Reviewing a pull request at an accounting software vendor, a senior engineer sees a rule meant to cut Claude off from a file server. It enumerates `GET`, `HEAD`, `POST`, `PUT`, `PATCH`, `DELETE` and `OPTIONS`, which are all the values that `methods` accepts in the Claude Tag API (beta, Claude Enterprise organizations only). The list looks complete, but it leaves a gap.

A block entry, meaning a Bundle's domain entry whose action is `block`, stops only the methods that it names. With all seven listed, a method outside that set, such as `PROPFIND`, isn't blocked. She asks for `null` instead:

```json
{
  "match": {"hosts": ["files.example.com"], "methods": null},
  "action": {"type": "block"}
}
```

That version blocks every method. In the Ruby SDK the field is `http_methods`, and in C# and Go it is `Methods`.